**Q: I was going to reuse `Authorization: Bearer $ANTHROPIC_API_KEY` to create a telemetry destination on Claude Platform on AWS. Is that how auth works there?**

On Claude Platform on AWS, the curl request authenticates with AWS SigV4 (AWS request signing) using your AWS credentials, instead of an Anthropic API key. Replace the Bearer header with these options:

```bash
--aws-sigv4 "aws:amz:$AWS_REGION:aws-external-anthropic" \
--user "$AWS_ACCESS_KEY_ID:$AWS_SECRET_ACCESS_KEY" \
-H "x-amz-security-token: $AWS_SESSION_TOKEN"
```

The `--aws-sigv4` value contains your region and ends in `aws-external-anthropic`. `--user` joins the access key ID and the secret access key with a colon, and the session token travels in the `x-amz-security-token` header. Send the signed POST to `https://aws-external-anthropic.$AWS_REGION.api.aws/v1/organizations/telemetry_destinations` to register the OpenTelemetry destination for your organization.